**I'm new to the Claude Compliance API. When I delete a Code Artifact, what do I put in the URL to say which one I mean?**

You put the Artifact's ID at the end of the path. The Delete Code Artifact endpoint is `DELETE /v1/compliance/apps/code/artifacts/{artifact_id}`, and `artifact_id` is its only path parameter. It is a string holding a tagged ID, one that starts with the `cart_` prefix, for example `cart_abc123`. For that Artifact the request line would be:

```
DELETE /v1/compliance/apps/code/artifacts/cart_abc123
```

Double-check the ID first, since the call permanently deletes that Code Artifact and all its versions and cannot be undone.